**Q: We don't use the Kubernetes or Compose setups. We run the sandboxes for self-hosted Claude Managed Agents ourselves. Do we still have to shuttle files through Git?**

No. When you run the sandboxes, you handle the files directly, and the steps depend on your model.

With a worker that you start, put the input files in the working directory (where the agent keeps its files) before you send the message. Read the results from that same directory afterward.

With a container that you start for each session, stage the session's files in a directory and mount that directory as the working directory. Collect the files after the container exits.

In both cases the file system is your interface, since no API serves the working directory.